# How Claude Code handles a bad value in a managed `sandbox` block

Managed settings are the Claude Code settings that an organization deploys to every developer's machine, and their `sandbox` block configures the sandbox and its restrictions. From Claude Code v2.1.283, one invalid value doesn't cost the whole block, because each field is validated separately. The warning identifies the field and states what Claude Code does with it. Versions before v2.1.283 are less forgiving: an invalid value outside `credentials` makes them discard every `sandbox` field except `credentials`.

On v2.1.283 or later, the outcome depends on the kind of field.

**Quoted Booleans.** A Boolean key written as the string `"true"` or `"false"` is read as that Boolean. No warning appears, and `/status` shows a notice asking you to remove the quotes.

**`failIfUnavailable`.** An invalid value for this key is dropped and isn't read as `true`. The reason is practical: an unreadable value must never prevent sessions from starting across a fleet.

**Every other invalid Boolean.** Claude Code substitutes whichever value keeps the sandbox strictest, until the value is fixed. Keys that switch on the sandbox or one of its restrictions, such as `enabled` and `network.allowManagedDomainsOnly`, count as `true`. Keys that loosen it, such as `allowUnsandboxedCommands`, count as `false`.

**Lists outside `credentials`.** In `excludedCommands`, `network.allowedDomains` and similar lists, the invalid entry is removed and the remaining entries are kept. When the value isn't an array, or when none of its entries is valid, the list doesn't apply at all.